**Is the EFS decision entirely Anthropic's, or does our vendor have to do something too?**

Both sides matter. Anthropic reviews and approves the application that your company submits from the software vendor's link, but the Claude requests you send through the vendor's product receive Enterprise Frontier Safeguards (EFS) only when that vendor supports EFS. An approved company whose vendor lacks support doesn't get EFS on those requests, so ask your vendor where it stands.

Two more conditions apply. EFS is a beta feature. And an approval obtained through a vendor reaches no further than your company's internal use, which the application asks you to confirm.